Some of the agent's instructions are common to every project and some change per project in the Long-Horizon Coding Agent Demo (anthropics/riv2025-long-horizon-coding-agent-demo, archived). The common ones, `prompts/system_prompt.txt` and `prompts/DEBUGGING_GUIDE.md`, are read on every run. The per-project ones are the build plan (`BUILD_PLAN.md`), the test guidance (`EXAMPLE_TEST.txt`) and the project's debugging context (`DEBUGGING_GUIDE.md`). Which copies of those three get loaded is decided by one variable, `PROJECT_NAME`, which fills in the path `prompts/{PROJECT_NAME}/`.